Someone in the United States who uses Claude Pro, Claude Max, or Claude Ultra, and who also has a Function membership, can ask Claude health questions that draw on their Function lab results. The feature built for this audience is the Function Health connector. Those three plans and that country define who the connector is available to.